**Who approves a merchant change, and who writes it**

In a merchant agent on the anthropics/commerce-agents packages, approving a staged change and writing it to the platform are separate jobs. The write always belongs to the backend's `apply_change`. The approval mark, under host approval, is set by host code, following the example of `change_action`. The commerce-builder plugin's `/scaffold-commerce-agent` command has the project's decision record in `CLAUDE.md` name the party that enforces approval, and it places two settings in the agent's config: `require_host_approval` and `approval_surface`.